# Decision guide: `/goal`, `/loop`, a Stop hook, or a scheduled task in Claude Code

**First question: does the work depend on an open session?** If it should run independently of any open session, as nightly tests and morning triage do, schedule it as a cloud or Desktop scheduled task. The remaining three options only keep the current Claude Code session going between prompts.

**Second question: what should trigger the next turn?**

| Option | What launches the next turn | What ends it |
| :- | :- | :- |
| `/goal` | The end of the previous turn; in an interactive session, also an idle check-in or automatic retry coming due | A model finds the condition met or impossible, a turn fails on an error you have to fix, or you run `/goal clear` |
| `/loop` | A time interval passing | You stop it, or the loop ends on its own |
| Stop hook | The end of the previous turn | A decision by your own script or prompt |

When the clock should drive the work, choose `/loop`. When one turn should follow directly from the last, the choice narrows to `/goal` or a Stop hook, since both fire after every turn.

**Third question: how widely should the rule apply, and what should check it?** With `/goal` you type a completion condition and it governs the current session only, which makes it a session-scoped shortcut. A Stop hook is defined in your settings file and takes effect in every session within its scope. It can run a script when you want a deterministic check, or a prompt when you want a model to evaluate the result. Pick `/goal` for a condition that belongs to one session's job, and write a Stop hook when the rule should carry across sessions or when a script should decide.